**We moved a long agent loop onto message threads and kept on-demand compaction switched on. Every call now fails with a 400. Bug?**

That 400 is expected. Message threads, a beta of the Claude Messages API (the `thread` field on `POST /v1/messages`, header `message-threads-2026-08-12`), don't support compaction of any kind, and a request that has `thread` and also sets the `compaction` parameter is rejected. Compaction on demand is therefore unavailable for as long as the request uses a thread.

Remove `compaction` from those requests. When the conversation needs shrinking, write a summary in your own code and start a new thread from it: a request with `"thread": {"type": "create"}`, the summary as an ordinary message, and your `system` and `tools`.